# Worked example: a background Claude Code session on Fable 5.1 stops

Priya starts a refactoring task in a background Claude Code session on Fable 5.1 and leaves for a meeting. When she returns, the turn has ended with this message:

```text
Fable 5.1 now uses usage credits · the prompt to confirm went unanswered · nothing was sent · answer it where this session is running, or /model to change
```

Claude Code had displayed its mid-session Fable usage-credits consent prompt, and the prompt closed with nobody answering. Dismissing the prompt can end a turn the same way. Two other wordings exist for this case: `Fable limit reached · continuing on Fable 5.1 uses usage credits, and the prompt to confirm went unanswered · nothing was sent · answer it where this session is running, or /model to change` and `Claude stopped here because Fable 5.1 now requires usage credits.`

Because this is a background session, Priya first attaches to it from the agents view. She sends another prompt, the consent prompt reappears, and she accepts. In a terminal or a hosting application, she would have sent the prompt there directly. With Remote Control connected to a terminal session, replying from her device would also have been an option, provided the prompt appeared on it.

Later that week a different message stops her: `You've hit your monthly spend limit`. This one is not about consent. Her plan includes usage, the request needed usage credits, and those credits had reached a spend limit. A request needs credits in two situations: a plan usage window has run out, or only credits pay for it, for example when the model bills to usage credits.